**Q: I'm new to all this. I've heard the Sendcloud plugin for Claude can work out duties and taxes, and that it does something with delivery choices at checkout too. Did I get that right?**

You did. Sendcloud is a shipping platform, and its plugin listing in the Claude marketplace includes tools for both jobs. The duties and taxes calculation has one tool, named `duties-and-taxes_Create_a_duties_and_taxes_calculation`.

Delivery choices at checkout fall under the `dynamic-checkout` prefix, where the listing shows two delivery-option tools, one with `get` in its name and one with `post`:

- `dynamic-checkout_checkout_api_get_delivery_options`
- `dynamic-checkout_checkout_api_post_delivery_options`

Checkout is also one of the parts of the delivery journey that the listing says a merchant can manage by asking Claude, once a Sendcloud account is connected.